The `max_tokens` stop reason is the cue for a retry in the Claude TypeScript SDK's tool runner (beta). Calling `setMessagesParams()` with a doubled budget flags state as modified, so the truncated message isn't appended and the next iteration repeats the same turn. A ceiling you choose, such as 8192, ends the retries through `break`.

```typescript
const MAX_TOKEN_CEILING = 8192;

for await (const message of runner) {
  if (message.stop_reason === "max_tokens") {
    const current = runner.params.max_tokens;
    if (current >= MAX_TOKEN_CEILING) {
      break;
    }
    const doubled = Math.min(current * 2, MAX_TOKEN_CEILING);
    runner.setMessagesParams((params) => ({ ...params, max_tokens: doubled }));
  }
}
```